When a streamed Claude Messages API reply contains a text block and a tool call, a client has to tell where one block ends and another begins. The stream marks the opening of each text or `tool_use` block, sends its content token by token or chunk by chunk, and marks its finish. Those signals are `content_block_start`, `content_block_delta` and `content_block_stop`.

```
event: content_block_start
data: {"type":"content_block_start","index":0,"content_block":{"type":"text","text":""}}

event: content_block_delta
data: {"type":"content_block_delta","index":0,"delta":{"type":"text_delta","text":"Hello"}}

event: content_block_stop
data: {"type":"content_block_stop","index":0}
```